Campaign data gathered from social, search and email may come in different formats, use inconsistent names, or have incomplete fields. Polishing all of that before analysis is unnecessary, and the time is better spent gathering thorough information across several channels. The files can go into the chat exactly as they are, because Claude works with messy data.